Among the financial metrics that the portfolio-monitoring skill tracks for a portfolio company is the leverage ratio. The skill, published in Anthropic's anthropics/financial-services repository, defines that ratio as Net Debt / LTM EBITDA. The numerator is net debt, and the denominator is EBITDA measured over the last twelve months (LTM).